Haruka runs a small pottery studio and wants a web address of her own for an online shop. While browsing the Claude marketplace she finds a plugin called MuuMuu Domain and wonders who is behind it before she connects anything.

The plugin is listed by GMO Pepabo. Muumuu Domain, written ムームードメイン in Japanese, is a domain registration service operated by GMO Pepabo, Inc. (GMOペパボ株式会社), so the company that publishes the plugin is the same one that runs the service. The listing describes the plugin in both Japanese and English and offers an "Add to Claude" button. Through it, Haruka could search for a free name, compare prices and start a purchase in conversation.